Support tickets at a small accounting software firm say that "the Stop button does nothing," and Carlos cannot tell from his records whether an aborted ledger export was stopped by a person or by a time limit. His product includes both a Model Context Protocol (MCP) client and an MCP server, connected over stdio.

MCP version 2026-07-28 gives two recommendations that fit. Both parties SHOULD log cancellation reasons for debugging, and application UIs SHOULD indicate when cancellation is requested.

The `notifications/cancelled` message has an optional `reason` string in its `params`, such as `"User requested cancellation"`, which can be logged or displayed. Carlos fills it in on the client and logs it on both client and server. He also changes the export screen to show that cancellation was requested as soon as Stop is pressed.